**Web tools need switching on when you self-host**

Web tools are the tools with which an agent searches and fetches. On a self-hosted Claude Managed Agents server, two conditions govern them. They have to be turned on before any agent can search or fetch, and the set that exists depends on the inference provider your server uses. An example from the hosted Tools guide that has an agent search or fetch therefore needs that step done first.